Augment Code, a maker of AI-powered software development tools, regularly tests the AI models that are available. The testing is done by contractors who work on real-world code tasks. Anthropic's case study on Augment, which uses Claude on Google Cloud and whose co-founder Scott Dietzen singled out Sonnet for its code abilities, says that Claude consistently performed well in these tests.